**Design Note: One Report Tool, Two Clouds**

**Context.** A reporting service asks Claude to write long documents through a user-defined tool. It runs on AWS today, and a second deployment on Google Cloud is planned. The editor shows text as it is produced, so the service depends on fine-grained tool streaming, the Claude Platform feature that sends tool input to the client during generation, with no server-side buffering or JSON validation.

**Question.** Does the design need a buffered fallback for either cloud?

**Findings.** The feature belongs to the Messages API, where its status is Available and its coverage is all models. The two clouds break down as follows.

| Cloud | Offering | Messages API support |
| --- | --- | --- |
| AWS | Amazon Bedrock | All models |
| AWS | Amazon Bedrock (bedrock-runtime) | All models |
| AWS | Claude Platform on AWS | All models |
| Google Cloud | Claude Models on Google Cloud (Anthropic managed) | All models |
| Google Cloud | Claude Models on Google Cloud (Google managed) | All models |

**Decision.** No fallback is needed for availability reasons. Any of the three AWS offerings supports the feature, and the choice between Anthropic managed and Google managed on Google Cloud can be made on other grounds. The tool definition sets `eager_input_streaming` to `true`, and each request enables streaming.

**Required handling.** Unvalidated fragments can add up to invalid JSON, and a `max_tokens` stop reason can end a parameter midway. Both deployments must accumulate the fragments, guard the parse and check the stop reason. When the input cannot be parsed, the service does not run the tool and returns a `tool_result` block with `is_error` set to `true`.